**Thirty minutes is the most a recurring session task starts late**

An hourly or daily prompt scheduled within a Claude Code session can begin anywhere from 0 to 30 minutes after its scheduled time. Shorter intervals slip less: 0 to 15 minutes for a task every 30 minutes, and 0 to 5 minutes for a task every 10 minutes. The limit is half the gap to the next run, capped at 30 minutes. This delay is Claude Code's jitter for recurring session-scoped scheduled tasks, and it covers every recurring schedule except one that runs every five minutes.